**Is Claude Managed Agents generally available, and does zero data retention apply?**

*We use Amazon Bedrock. I assumed Managed Agents was GA and that zero data retention covered it automatically. Is that right?*

Both assumptions need correcting. Claude Managed Agents is in beta, with the beta header `managed-agents-2026-04-01`. It carries beta status on all four supported platforms: the Claude API, Amazon Bedrock, Claude Platform on AWS, and Claude Models on Google Cloud (Anthropic managed).

Managed Agents is not eligible for zero data retention (ZDR). Sessions are stateful resources, and their transcripts persist until you delete them. One exception exists: self-hosted Managed Agents under Legacy ZDR is eligible.